**Q: How does Claude Platform let developers use something that hasn't made it into the standard API yet?**

Through beta headers. A beta header gives you access to experimental features and new model capabilities before they become part of the standard API. Outcomes in Claude Managed Agents are a concrete case. With an outcome, you describe the end result and supply a rubric, and the agent self-evaluates and iterates until the target is met or it runs out of iterations. The feature is in beta on every model, and it depends on the beta header `managed-agents-2026-04-01`. When a Claude Platform feature names a required beta header, as outcomes do, that header is how you reach it.